**Organization settings → spend by project or tag**

Spend by project or tag is a page under **Organization settings** in claude.ai, reached at `https://claude.ai/admin-settings/usage/projects`. Group the view by a tag key, a reporting category such as `team`, and it shows Claude Enterprise usage and cost for each value of that key, such as `research` or `legal`. The figures aren't limited to project tags, the labels placed on claude.ai projects. Tags on chats and on sessions are counted in the totals too. Project tags are for Claude Enterprise organizations, and the Admin API that sets them is in beta.